Hiking, cycling, running and mountain biking are the four kinds of route that Claude can look up in a library described as community-verified. That route library belongs to komoot, and Claude reaches it through the komoot connector listed in the Claude marketplace. A cyclist or a trail runner looking for a route near a given place can therefore ask Claude to search komoot's collection.